**I keep seeing a "SAP-like" number in Binder Gauntlet's developability checks. How is it built, and how do I judge whether it's high?**

The score is calculated per residue, after Chennamsetty et al. 2009. The developability reference of Anthropic's Binder Gauntlet skill sums over the atoms within a 5 Å (or 10 Å) sphere. Each term is the atom's solvent-accessible surface area (SASA) divided by the maximum side-chain SASA of that residue type, multiplied by residue hydrophobicity on the Black & Mould scale with Gly = 0. The report gives the maximum per-residue SAP and lists free-surface residues with SAP > 0, which marks a net-hydrophobic exposed neighbourhood. That count is compared with the positive control or reference proteins, not with a fixed cut-off.